`claude_insights_report_feedback_submitted` is logged in the Claude Compliance API feed when someone submits feedback on a Smart Report, an aggregate analysis of organization usage. Three kinds of people can be behind it: an organization admin, the delegate who ran the report (a member allowed to run reports on a limited scope), or a member the report was shared with. The record returned by `GET /v1/compliance/activities` identifies the rated report but omits the ratings and the member's written comment.